**I'm reading the Android virtual-agent example in the Zoom plugin from Anthropic's knowledge-work-plugins repo. The native bridge gets attached the moment the script is injected, right?**

No, it waits. The Kotlin function `injectJavaScriptFunction()` builds a `javascript:` string and runs it with `webView.loadUrl(js)`, but that script only registers a listener for the `zoomCampaignSdk:ready` window event. When the event fires, it checks that `window.zoomCampaignSdk` exists, and only then assigns `window.zoomCampaignSdk.native`.

```kotlin
private fun injectJavaScriptFunction() {
    val js = """
        javascript: window.addEventListener('zoomCampaignSdk:ready', () => {
            if (window.zoomCampaignSdk) {
                window.zoomCampaignSdk.native = {
                    exitHandler: { handle: function() { AndroidExit.handleExit(); } },
                    commonHandler: { handle: function(e) { AndroidCommon.handleCommon(JSON.stringify(e)); } }
                };
            }
        });
    """.trimIndent()
    webView.loadUrl(js)
}
```

If `window.zoomCampaignSdk` is missing when the event fires, nothing is assigned.